A Go service at a brewery flags employees as "stalled" when their Claude course record hasn't been touched for two weeks. One cellar manager objects, since he has worked through a lesson every evening.

The service reads `UpdatedAt`, the Go and C# name for the `updated_at` field of a Claude Academy enrollment in the Admin API (`updatedAt()` in Java, `updatedAt` in PHP). That timestamp is the latest of three things: when Claude Academy recorded the enrollment, when its status or badge last changed, and when the member moved it to your organization.

Going through lessons doesn't change it unless the status changes too. The manager's first lesson moved him from `enrolled` to `in_progress`, and the lessons after that left the timestamp alone. Because `updated_at` shouldn't be used to measure activity, the brewery's "stalled" flag has to go.